**Two of my calls to the beta Claude Messages API got cut off. One says `max_tokens` and the other says `model_context_window_exceeded`. Aren't those the same thing?**

They point at different limits. A `stop_reason` of `"max_tokens"` means the response reached either the `max_tokens` value in your request or the model's maximum. The `max_tokens` parameter is the most tokens to generate before stopping, and different models allow different maximum values for it.

A `stop_reason` of `"model_context_window_exceeded"` means the model reached its context window limit. The matching `stop_details` type describes it as the turn filling the model's context window.

When you log truncated responses, keep the two values apart. The first one concerns the cap on generated tokens, and the second one concerns the context window.